**Q: I'm writing a generic response handler for Claude Sonnet 5.5 that must support both thinking modes. What should it assume about content blocks?**

Assume nothing about position, and branch on each block's type. The first block may be `thinking` in either mode. With adaptive thinking, its `thinking` field is empty under the default `display: "omitted"`. With `between_tools` (no up-front thinking), it can be a progress update.

Under `between_tools`, notes that Claude Sonnet 5.5 writes between tool calls arrive as `thinking` blocks when they run longer than a sentence or two. Each block carries a summary of the note. Send those blocks back unchanged with the rest of the assistant turn. You see the summary, but the returned block gives the model the full note it wrote.